Some fetch failures on Claude Platform concern limits or the service rather than the address. When an internal error interrupts the web fetch tool, the result's `error_code` reads `unavailable`. Using the tool more times than its maximum number of uses allows produces `max_uses_exceeded`. Exceeding a rate limit is a separate condition with its own code, `too_many_requests`. Each is delivered in a `web_fetch_tool_result` block rather than as an HTTP error status.